**Question:** If my organization's managed settings need my consent, will `claude update` stop partway through and ask me for it?

**Answer:** No, not from Claude Code 2.1.246 onward. That release changed both `claude install` and `claude update` so that a pending managed-settings consent prompt is deferred instead of appearing mid-command. The prompt is not dropped: it waits and appears in your next interactive Claude Code session. Before 2.1.246, these two commands would prompt for the consent in the middle of the install or update.